Samuel doubts that one extra sentence could matter in the prompt behind his Claude API homework helper, so he has never bothered to test small additions.

A prompt evaluation workflow can settle the question by scoring both versions on the same sample questions. Claude Academy offers an illustrative case. Prompt v1 only asked Claude to answer the user's question and averaged 7.66 from a grader that scores from 1 to 10. Prompt v2 added one instruction after the `{question}` placeholder in the Python template:

```python
prompt = f"""
Please answer the user's question:

{question}

Answer the question with ample detail
"""
```

Run through the same evaluation, v2 averaged 8.7, indicating that the added guidance helped produce better responses. Those figures are an example, so Samuel needs to measure the effect on his own questions.